**Q: One of my custom tools is called `ant__lookup`. Must I rename it in a separate step before enabling dynamic workflows?**

A single step is enough, but the name has to go. Claude Managed Agents (beta) reserves the `ant__` prefix. While an agent has a custom tool whose name starts with it, updates fail with a 400 error until you send `tools` without that name. Rename or remove the tool in the same update that turns `workflows` on.

Check the other agents too. Creating a session is refused with a 400 error if the session's agent has such a tool, or if any agent listed in `workflows.predefined_agents` or `subagents.predefined_agents` does. These settings belong to the `multiagent_20261001` type, which Amazon Bedrock doesn't support.